**Questions and answers: what a successful Artifact download can still be missing**

These answers concern the Compliance API's Download Code Artifact Content endpoint.

*Does a `200` ZIP hold all of a version's files?* Not necessarily. Some files, or every file, can be left out. The archive's index, `files.json`, lists included files in `files` and excluded ones in `omitted_files`.

*Why would a file be omitted?* Some Artifacts are made from an Artifact type, itself an Artifact that holds shared files such as the app displaying every Slides deck. Those can be dropped when an organization other than the Artifact's owns the type, as Anthropic does for built-in types, or when the type has access rules the API does not recognize. Other files that the version points to in another Artifact can be dropped as well. Each omitted entry gives `original_path`, `sha256`, `size_bytes` and `mime_type`.

*Is data saved while people use the Artifact included?* For Artifacts other than Claude Docs and Claude Sheets, the download is the latest version, zipped under `multi_file_format=zip` when it has more than one file. Content outside the version's files, including usage data and separately uploaded files, is never in a single file and is in a ZIP only if `files.json` lists it. Neither `files` nor `omitted_files` reveals its absence.

*Can a Claude Sheet's .xlsx lose values?* Formulas that .xlsx cannot hold are written as their results. When calculation doesn't finish in time, every formula comes with `#VALUE!`.

*Can dashboard or film data be truncated?* For Claude Data dashboards and Claude Motion films, `files/_data.jsonl` stops at 30 MiB, about 10,000 records or a time limit, still with `200`; these limits can change. Dashboards lose saved query results, then saved rows. Films lose the media file list, then code and editors' changes.